Seedance 2.0 Reference-to-Video (R2V) prompts should not re-describe what the reference inputs already show, the QuickDesign skill in anthropics/claude-plugins-community warns. Verbose re-descriptions dilute the reference anchor, and the result is cross-segment drift in face, hair, wardrobe, setting and smaller props. Instead of listing hair, clothes and room, the prompt points to `@Image1`, the label for the first reference image. The skill's correct example is:

```
@Image1 in the same setting. Hands at his sides. He says: "..."
No music score. No subtitles or on-screen text.
```